**Choosing an MCP tunnel install path for local testing**

A developer testing an MCP tunnel locally, or one who created a tunnel without enabling **Set up programmatic access**, provisions it without the automated `setup` container. That means copying the domain and token out of the Claude Console, running `openssl` to produce the certificates, and adding the CA certificate to the tunnel personally. Among the Docker Compose deployment options for Claude Platform's research preview MCP tunnels, this is the manual flow, named "Without programmatic access".